**Making Claude ask before an unreviewed shell command**

In Claude Desktop 19.39161.1 or later on 3P with Microsoft Foundry, Claude tab sessions in Manual mode send shell commands for review by the inference provider, and a command may come back with no verdict. Such a command normally runs, although Claude may refuse it when the content of the request blocked the review, as with an overly long request. An administrator who wants the user asked beforehand sets `Bash` to `"ask"`. The configuration key that holds this choice is `builtinToolPolicy`.